The cancel-ralph command in the Ralph Loop plugin for Claude Code gives Claude three steps to follow when the loop file `.claude/ralph-loop.local.md` exists. First, Claude is to read the file and take the current iteration number from its `iteration:` field. Second, it is to remove the file using Bash:

```bash
rm .claude/ralph-loop.local.md
```

Third, it is to report "Cancelled Ralph loop (was at iteration N)", with N replaced by the iteration value it read.